Lightbringer's patent-analysis suite can be run from Claude through the Lightbringer plugin, which handles patent and invention management in the chat. The suite is applied to an invention disclosure, meaning a written description of an invention. It returns structured feedback on three aspects of the disclosure: clarity, problem framing, and completeness.